**Migration note: moving a thinking-enabled tutor from Claude Haiku 4.5 to Claude Haiku 5.5**

Two differences between these models affect long conversations on the Claude API. One concerns thinking blocks, which hold the reasoning Claude produces before its answer, and the other concerns the price of long prompts.

**Old thinking now stays.** On Claude Haiku 4.5, the API removes thinking blocks of previous assistant turns automatically when the application passes them back. This leaves more token capacity for conversation content, and the developer writes no stripping code. The same default applies to all earlier Haiku models, to Opus models before Claude Opus 4.5 and to Sonnet models before Claude Sonnet 4.6.

Claude Haiku 5.5 belongs to the other group, where previous thinking blocks are kept by default and occupy the context window like any other input tokens. That group also contains:

- Claude Opus 4.5 and later Opus models
- Claude Sonnet 4.6 and later Sonnet models
- Claude Fable 5.2, Fable 5.1 and Fable 5
- Claude Mythos 5.2, Mythos 5.1, Mythos 5 and Mythos Preview

**Billing follows.** Thinking tokens are charged as output tokens once, at generation. On Claude Haiku 5.5, the kept blocks then become part of later requests' input and are charged as input tokens along with the rest of the history.

**Long prompts have a price threshold.** Long-context requests are normally billed at standard pricing. Claude Haiku 5.5 is the exception: prompts over 100,000 tokens cost more. Retained thinking adds to the prompt, so a long tutoring session reaches that threshold sooner than it would without those blocks.

**The default can be changed.** A team that wants earlier reasoning dropped on Claude Haiku 5.5 can use thinking block clearing, which overrides a model's default in either direction, from keeping to stripping or the reverse.